**Q: I've built an MCP server and want people to use it in Claude. I keep seeing "directory" and "custom" connectors. Do I have to pick one?**

You can choose either route or use both. A directory connector is an MCP server that Anthropic has reviewed and listed in its connector directory. A custom connector is an MCP server that someone adds to Claude by entering its URL, and that person can be an individual user or an organization Owner. Anthropic doesn't review custom connectors.

As the developer, you have three options: submit the server for a directory listing, hand out its URL so people add it as a custom connector, or combine a listing with custom distribution.